**The `retry-after` header in the Anthropic Java SDK**

`retry-after` is a response header that sets how long the Anthropic Java SDK pauses before it resends a failed Claude API request. The SDK waits as long as the header says. Otherwise it uses a short exponential backoff, meaning a delay that grows from one attempt to the next. This pause falls between attempts, of which there are three in total by default.